A paralegal, a founder with outside counsel and a person with no lawyer to call each fall into a different category when setting up the Legal Builder Hub plugin. Attorneys, paralegals and legal ops staff under attorney oversight choose "Lawyer or legal professional." Founders, business leads, contracts managers, HR and procurement staff who have an attorney to consult choose "Non-lawyer with attorney access." Anyone handling things themselves chooses "Non-lawyer without regular attorney access." These three roles are the choices in the first Part 0 question of the `legal-builder-hub` plugin's `cold-start-interview` skill.